Managing Claude for M365 from the Enterprise Admin Console splits a member's error reports, which go to Sentry, into two phases. Until the member has connected to the organization's provider, the reports follow the rules for a Claude account sign-in, under which a report includes the user's account ID, the hosts the add-in contacted, and the browser's user agent string. Once the member has connected, the reports follow the rules for third-party platform deployments.